To work out what Claude really does in each Slack channel, a developer at a landscaping company wrote a helper that reads a channel's values, reads the workspace's values, and merges the two by hand.

The Terraform provider `anthropics/anthropic` can return the end result directly. In Claude Tag, a beta for Claude Enterprise organizations, a channel or workspace inherits a setting that it doesn't store. The data sources for one item, `anthropic_beta_claude_tag_slack_channel` and `anthropic_beta_claude_tag_slack_workspace`, take an argument that chooses the view:

```hcl
include_inherited = true
```

With that line, the data source reads the settings that apply after inheritance instead of the stored ones. The developer can delete the merge helper and use this view to report effective behavior. Leaving the line out gives the stored settings, which show what the channel or workspace itself holds.